The Model Context Protocol (MCP) is an open protocol for integrating LLM applications, meaning software built on large language models, with external data sources and tools. It supplies a standardized way to connect a language model with the context it needs. The protocol is not tied to one kind of product: a developer can apply it when building an AI-powered IDE, when enhancing a chat interface, or when creating a custom AI workflow.